**I remember the VS Code extension only respecting `permissions.defaultMode` on certain plans. Is that still true?**

That limit belongs to versions of Claude Code before v2.1.283. On those versions, the VS Code extension applied `permissions.defaultMode` from managed settings or `~/.claude/settings.json` only on Pro, Max, Ultra, and Team plans, and only in sessions that fetch feature flags.

From v2.1.283 on, that restriction no longer applies, but `permissions.defaultMode` is still third in line for the starting permission mode. The extension prefers `claudeCode.initialPermissionMode`, then your most recent mode indicator choice if it was Manual, Accept edits, or Auto. It also disregards `permissions.defaultMode` when `claudeCode.claudeProcessWrapper` is set. If your default seems ignored, check your version and then those higher-priority inputs.